**Claude posted "This conversation is too long for me to process" in our Slack thread. I've mentioned it three more times and get nowhere. Will it clear up if I wait?**

No, waiting won't help. When Claude Tag (Claude working in Slack) posts "This conversation is too long for me to process and I couldn't finish this turn — please start a new thread to continue.", the thread has grown past what one session can hold. That condition is permanent for the thread: it stays too long forever, so another mention there can't succeed however long you wait. Start a new thread to continue the work.